**Another tool keeps secrets in `vault.yml` at my repo root. Will `ant apply .` turn it into a vault?** *I know that names like `environment_staging.md` get detected, so this worries me.*

The name alone won't do it. `ant apply` infers other Claude API resource kinds from a file name prefix, but vaults are deliberately excluded, because other tools name their secrets files `vault.yml`. Even `vault_staging.yaml` isn't recognized by name. A directory walk skips files that match no kind rule.

To declare a real vault, keep its file in `vaults/` or give it a top-level `type`:

```yaml
type: vault
display_name: Staging
```

A vault's only fields are `display_name` and, optionally, `metadata`. Vault files need `ant` CLI version 1.34.0 or later.